Publishing a design system, deleting one, or choosing the organization's default design system can be delegated on the Claude Enterprise plan through the custom role permission named Claude Design Admin. Submitting directory listings, managing them, and viewing observability for those the organization has published is delegated through a different one, Directory management. Neither can be granted as read-only, because Manage is their only level, and the member receiving them must have the "Custom" role.